**`claudeCode.allowDangerouslySkipPermissions`**

The `claudeCode.allowDangerouslySkipPermissions` setting in the Claude Code VS Code extension adds Bypass permissions to the mode selector. It defaults to `false`. Turn it on only in sandboxes that have no internet access. The setting is also a prerequisite for giving `claudeCode.initialPermissionMode` the value `bypassPermissions`, which makes new conversations start in that mode.